Sending a link to three coworkers does not limit access to those three if the artifact was shared organization-wide. On Team and Enterprise plans, that setting opens a Claude artifact to anyone in the organization, link or no link. So review its contents first, saved entries included, and when just a handful of colleagues should see it, use Share to add those people individually rather than everyone in your organization.